In a pull request for an architecture firm's specification-drafting vendor, a developer proposes a fallback: if registering a customer's storage fails, drop the customer identifier and submit again. The failure that prompted it reads `grant_required`.

The reviewer should reject that fallback. On Claude Platform, a platform that offers Enterprise Frontier Safeguards (EFS) can get `grant_required` when it registers a customer's bucket with that customer's user profile ID. A retry without the user profile ID is exactly what must not be done.

The fix is to contact the Anthropic account team. A better version of the code stops the registration when it sees `grant_required`, leaves the user profile ID in place, and notifies a person who can reach the account team.